**Not linked** is the **Linked account** choice that produces a workspace key when you create a Developer API key in the Claude Console. Workspace keys are legacy, and each one works only inside the workspace where it was created. For a new integration, link the key to yourself or to a service account instead. A personal or service account key is tied to an identity, so it can't outlive the person or service account that owns it.